**Deleting a custom skill in Claude**

"Delete" removes a custom skill, one you uploaded to teach Claude your workflows. The steps are:

1. Go to Customize > Skills.
2. Click the skill to view its details.
3. Disable it with the toggle in the upper right corner.
4. Click the "..." button next to the toggle and select "Delete."
5. Click "Delete" in the confirmation prompt.

If you change your mind, you can add the skill again by re-uploading the file.